"Standard PDF (no passwords/encryption)" is the format rule for PDF support on Claude Platform. The first half is permissive: Claude works with any standard PDF. The parenthesis holds the exception, which rules out two kinds of file, those protected by a password and those that are encrypted. Format is one of three requirements for a PDF request, and the other two are the maximum request size and the maximum number of pages.